`BetaGoogleManagedProjectDataControls` is the object returned by the Claude API's beta Update Google-Managed Project Data Controls endpoint. It records a Google Cloud project's encryption key settings and storage bucket settings for Claude on Google Cloud's Agent Platform, and both keys and buckets are set region by region. An organization has one of these objects for every Google Cloud project whose ownership it has proved. Reading and updating the object are possible; creating or deleting it is not.